# True or false: five claims about Message Threads

Message Threads are a Messages API beta (header `message-threads-2026-08-12`) in which the `thread` request field makes the server hold a conversation for a short time. Judge each claim, then read the answer.

**1. "Setting the `compaction` parameter shortens a long thread."**
False. A request with `thread` that sets `compaction` returns a 400. So does one that sends a `compaction` block with the `compact-2026-09-04` beta header. Threads don't support compaction, on demand or otherwise.

**2. "A threaded conversation can still be compacted."**
True, if your code does it. A thread is append-only, so its earlier turns can't be replaced. Write the summary yourself and send it as an ordinary message in a new create request (`"thread": {"type": "create"}`), including `system` and `tools`.

**3. "No form of context editing works with a thread."**
False, by one exception. Context editing is unsupported apart from `clear_thinking_20251015` with `keep: "all"`.

**4. "Using a thread affects my other ZDR eligible features."**
False. Threads themselves are not ZDR (zero data retention) eligible, but using them doesn't affect your use of features that are. The API keeps a thread only in memory, under encryption with a server-managed key. Nothing of it is written to durable storage, and deletion happens at most 1 hour after the thread was last used.

**5. "After the create request, the files in the conversation still have to exist."**
True. Files are held by reference, so each file that the conversation uses must be kept available.